"Now find your own loops" is Part II of the exercises in "The 4D Framework" lesson of Claude Academy's AI Fluency for Creative Work. Learners pick a collaboration of their own and locate the Two Nested Loops in it: the inner loop of Description and Discernment, and the outer loop of Delegation and Diligence. The collaboration can be with an AI system, with a human (an editor, printer, contractor or co-writer), or one of each.